**The administrative burden in wealth management, and the company built to address it**

Financial advisors are paid to give advice, yet much of their working day goes elsewhere. Anthropic's case study of Nevis cites an estimate that advisors spend up to 80% of their time on administrative work. The cause is client data scattered across multiple siloed, outdated systems. Advisors spend hundreds of hours moving data from one platform to another, managing entries in the CRM (the customer relationship management system), drafting follow-up emails and documenting meeting notes. The case study says this slows advisors down, limits firm growth and restricts access to expert financial advice for millions of families.

One Nevis customer has put daily numbers on the problem. Michael Dodds, President and Financial Advisor at Dodds Wealth, said: "Each of our advisors spends 1-2 hours each day managing data input into our CRM. Then each member of our ops team spends 2-3 hours each day inputting that information into our custodial platform." He added, "Nevis is fixing that."

Three former Revolut executives founded Nevis: Mark Swan (CEO), Philipp Burda (CPO) and Ivan Chalov (COO). Burda led AI initiatives at Revolut, where he saw the potential of large language models to automate middle- and back-office operations. They left believing that AI will transform the part of financial services with the heaviest administrative burden and the greatest upside potential for automation.

The result, also called Nevis Wealth, is an AI platform for wealth management that helps advisors automate administrative tasks end-to-end. Anthropic lists it as a small, Europe-based financial services company using the Claude Platform. Its customers are US wealth management firms, and the Registered Independent Advisors it supports collectively manage more than $50 billion in client assets.